A Salesforce Permission Set controls how much of the CRM Claude Tag's Salesforce connector can reach. The admin assigns it to the integration user, the dedicated account set as the run-as user of the connected app, and scopes it to just the objects and fields Claude should have. The recommended way to begin is with read-only permissions. Claude writes to records only if that access is granted.